The data-use guardrail in the SKILL.md of k12-check-for-understanding, a formative math check skill in anthropics/k12-teacher-skills, governs attribution. It tells Claude not to name any of the origins of the misconceptions and guidance drawn from the Learning Commons Knowledge Graph, whether publishers, curricula or research datasets. The ban covers both output files and every chat message.